An agency that wants an identical Windsor.ai review of all its clients, or a business that wants one across each of its brands, sites, locations or markets, gets back a row with flags for each client or brand from the agent called portfolio-analyst. When the job is multi-step paid social performance work for a single business or client, the agent to use is social-ads-analyst. Both come with the Windsor.ai for Social Ads plugin in the Claude marketplace.